A non-null `workflow_run_id` marks a thread in Claude Managed Agents (beta) as part of a dynamic workflow run. The run's threads carry the value, and so do the `session.thread_created` events that announce them. Every other thread has `null` there, as does its creation event. The field matters most when a run uses an agent listed in `workflows.predefined_agents`. That thread's `agent` is the agent's snapshot, just as on a roster agent's thread, so nothing but `workflow_run_id` separates it from a delegated thread.